**`remaining` rests on a running total of removed messages**

`remaining` resumes a Claude API task budget (an advisory token allowance for an agentic loop; beta header `task-budgets-2026-03-13`) after client code compacts the history. It equals `total` minus a cumulative figure: the usage of every message the client has taken out so far, across all of its compactions and not only the latest one. Content that still travels in the request stays out of that figure, and this includes any summary the client wrote. The server counts those tokens on its own.